Each pass of the Claude SDK tool runner, the beta helper that automates Claude's tool loop, follows four steps:

1. It sends its current state to the Messages API.
2. It yields the response message to your loop.
3. Your loop body runs and may read the message or modify state.
4. It checks whether you changed the message history.

With history untouched, a message containing tool calls leads the runner to append the assistant message and the tool results and continue, while a message without tool calls ends the loop. With history changed, the runner skips its append and uses your state as is.